**Organization artifacts in Explore (beta)**

"Organization artifacts in Explore (beta)" is one of the capabilities available in custom roles on Claude Enterprise plans. It lets members browse, on Explore, the artifacts that have been shared across their organization. The capability is in beta, and it has a prerequisite: it requires the Artifacts capability, which covers creating, publishing, and sharing artifacts. A member without it loses browsing on Explore but can still open any artifact that someone shares with them by link.